**Q: I pressed Stop in a Code tab session and a subagent just carried on working. We're on a third-party deployment of Claude Desktop. Shouldn't Stop end everything?**

Not for subagents, the helpers that Claude starts to handle part of a task. Claude Desktop v3.1623.0 (2026-10-20) changed subagents in Code tab sessions of third-party (3P) deployments to run in the background, even when Claude asks for the foreground. As a result, they keep running after Stop, so what you saw is the expected behavior.

That release also let Claude start a fork of the conversation as a subagent, so a background subagent may be a branch of the conversation you were having.